**From one message class to three: the Java SDK's v2 and v3 compared (Claude API)**

One class described every request message in v2 of the Claude API Java SDK, whatever its role. With v3 and API version `2026-10-21`, each role has a class of its own, and a union ties them together. Requests barely notice: the only JSON difference is that `role` precedes `content` in a beta system message.

| v2 | v3 |
| --- | --- |
| `MessageParam` (single class) | union of `UserMessageParam`, `AssistantMessageParam`, `SystemMessageParam` |
| `MessageParam.Content` | `MessageContentParam` |

Beta code follows this layout too, since `BetaMessageParam` is split into classes that carry the same names behind a `Beta` prefix.